**Q: There's a `stop_reason` of `max_tokens` nested in an advisor block of my Claude API response. Does that mean my whole reply got cut off?**

That field describes the advisor, not the overall message. In the beta Claude Messages API (`POST /v1/messages`), the `stop_reason` on an `advisor_result` or `advisor_redacted_result` block is the stop reason of the advisor sub-inference, meaning the advisor model's own run. It uses the same values as the top-level message `stop_reason`, and it can be null.

On an `advisor_result`, `max_tokens` tells you that the advisor's output was truncated. The cutoff was either the advisor tool's `max_tokens` value or the advisor model's policy cap. For the message as a whole, read the top-level `stop_reason`.